**Q: I deleted my `code-reviewer` custom agent and then resumed an old Claude Code session that used it. I figured the session would either refuse to resume or keep the agent's limited tool list. Which is it?**

Neither. When you resume a session that was running a custom agent, started with `--agent` or the `agent` setting, and Claude Code finds no agent by that name, the session still resumes. It continues with the default tools and system prompt, so the agent's tool restrictions no longer apply.

Claude Code warns you that the session was running agent 'code-reviewer', "which is no longer available." To get the restrictions back, re-create the agent and resume again. You can also resume with `--agent <name>` naming an agent that exists, to run the session as that agent.